A data engineer is writing validation rules for problem-list entries loaded into a sandbox. Some entries lack a diagnosis code, others do not say whether the problem is still active, and she is about to reject both kinds.

These entries map to the FHIR R4 Condition resource. According to the resource examples reference in the `fhir-developer` skill of Anthropic's Claude for Healthcare plugin (repository anthropics/healthcare, experimental and not validated for clinical use), Condition requires only `subject`, the reference to the patient. The reference notes explicitly that `code` and `clinicalStatus` are optional. Her required-field check should therefore fail an entry that has no `subject`, and it should let entries without `code` or `clinicalStatus` through. The required element looks like this:

```json
"subject": {"reference": "Patient/123"}
```